A QA tester has inherited a Windows program that joins a video call, and she needs to point it at a different meeting without touching the C++ code. In the quick start of the Zoom plugin's Windows Meeting SDK skill, from Anthropic's knowledge-work-plugins repository, credentials live in a `config.json` file with four keys: `sdk_jwt` for the JWT token, `meeting_number`, `passcode` and `zak`. The skill's example looks like this:

```json
{
  "sdk_jwt": "YOUR_JWT_TOKEN",
  "meeting_number": "1234567890",
  "passcode": "password123",
  "zak": ""
}
```

The values shown are placeholders, and `zak` is left empty. She replaces the token, meeting number and passcode with real ones. In the skill's project layout, `config.json` sits in the app folder next to the `.cpp` and `.vcxproj` files.